**The beta messages interface and automatic resuming**

`client.beta.messages` is the Anthropic SDK interface through which automatic resuming of Resumable Messages (beta, Claude API) takes effect. C# and Go spell it `client.Beta.Messages`, Java and Rust spell it `client.beta().messages()`, and PHP spells it `$client->beta->messages`. On a client that was created with an auto-resume helper, requests through this interface get two things from the SDK: it enables Resumable Messages, and it sends the beta header.